**Q: New to this. Mantle is enabled in Claude Code, but how do I choose which model it actually uses?**

There are two ways. At launch, pass the model ID with the `--model` flag:

```bash
claude --model anthropic.claude-haiku-4-5
```

In a session that's already running, use the `/model` command instead.

IDs for Mantle, Amazon Bedrock's endpoint for the native Anthropic API shape, start with `anthropic.` and have no version suffix. Use one your organization has been granted, since availability varies by account. To have a Mantle model show up as an entry in the `/model` picker, add its ID to `availableModels` in your settings file, keeping in mind that this setting limits the picker to the entries you list.